**Q: I know Claude Code can output streaming JSON in print mode. Can I also feed it streaming JSON, or does input have to be plain text?**

Input can be either. The Claude Code CLI flag `--input-format` sets the input format for print mode (`claude -p`), and it has two options: `text` and `stream-json`. To use streaming JSON in both directions, set the input and output flags together:

```bash
claude -p --input-format stream-json --output-format stream-json --verbose
```

The option lists aren't identical. `--output-format` accepts `text`, `json` and `stream-json`, while `--input-format` has no `json` option.